# What a Claude Tag session hands back

Claude Tag is Claude working inside a team's Slack channels. Someone writes `@Claude` with a task, a working session runs it, and the outcome appears in the thread where the request was made. Claude picks a form that suits the work, and there are four of them.

A **reply** is an ordinary Slack message holding an answer, a list, or a summary. Questions and short results come back this way. A **file or chart** is attached to the thread just as a colleague would share one, and it suits data, images, and generated documents. A **page kept current** is a reply, file, or chart that Claude edits in place over time, which is the form behind digests, indexes, and standing reports. A **hosted page** is a web page published on claude.ai with its link in the thread, used for dashboards, prototypes, and reports.

Hosted pages outlive the session that built them. Anyone with access to the channel can open one, and Claude revises it when someone asks in the thread.

Code work usually ends differently. The typical result is a draft pull request opened under the Claude GitHub App, and Claude posts the link to it in the thread.

On a longer task, something arrives before any result does. Claude's first reply is a checklist, meaning a live list of tasks that it edits in place while working. Slack doesn't notify anyone when a message is edited, so the list can advance for minutes without an alert. A thread that seems quiet usually holds a task in progress, and opening it to look for newly checked items confirms that.